Someone in each department has to keep its Claude plugins maintained, notice when a group such as Demand Gen needs a plugin separate from Marketing's, and review the department's skills every quarter for curation. That same person gets the team started by writing 2–3 starter skills, leading a skills workshop, and helping colleagues audit their workflows and come up with use case ideas. Successes and problems alike are reported in a shared cross-department channel. In an organization-wide Claude rollout, these duties belong to the champion.